All but one of the links on the Claude Platform docs page "Model cards" go to the host www.anthropic.com and spell out a model or generation name. The exception ends in `.pdf` and is served from www-cdn.anthropic.com: https://www-cdn.anthropic.com/c7822cdc35ad788ec87e14b3a9d45010f1f86c38.pdf. That file describes Claude Sonnet 3.5 and Claude Haiku 3.5 in detail, and its listed title is Claude Haiku 3.5 and Sonnet 3.5 System Card.